A contractor builds a browser-only meeting-agenda tool and tests it with her own Claude account, where it runs well. Switched to her client's organization, the same page is refused, although it still sends `anthropic-dangerous-direct-browser-access: true`, the header that the Claude API requires on direct browser calls. She goes looking for a switch in the Claude Console.

She won't find one. Certain organization and workspace settings block browser requests to the Claude API even when that header is present. They include Legacy zero data retention (Legacy ZDR) and HIPAA readiness. No Claude Console setting overrides the block.

The fix is in the tool's design. The block covers only requests with an `Origin` header, which browsers add and server-side HTTP clients normally don't. She adds a back end that holds the credential and creates its own new request to the Claude API, and the page calls that back end.